A contractor is porting an agent from Python to TypeScript for a property-management firm. The client wants a ceiling on how long it keeps working, a ceiling on cost, lighter thinking for simple jobs and sign-off before risky actions. He is hunting for four separate configuration mechanisms.

In the Claude Agent SDK, all four are fields on one options type: `ClaudeAgentOptions` in Python and `Options` in TypeScript.

| Need | Python | TypeScript |
| :- | :- | :- |
| Number of turns | `max_turns` | `maxTurns` |
| Cost | `max_budget_usd` | `maxBudgetUsd` |
| Reasoning depth | `effort` | `effort` |
| Tool approval | `permission_mode` | `permissionMode` |

A turn is one pass through the agent loop. Not all models support the `effort` parameter, so he should confirm that the client's model does. For the port, he moves each value from `ClaudeAgentOptions` to its counterpart on `Options`.